**The `compact-2026-01-12` beta header in the Claude API Rust SDK**

`compact-2026-01-12` is the beta header that compaction requires in the Claude API Rust SDK (the `anthropic` crate). Compaction is a beta feature, so its requests go through `client.beta().messages()` and use the `MessageCreateParams` from `anthropic::types::beta::messages`, not the one in `types::messages`. Setting a beta field doesn't add the header, so call `add_beta()` on the params.

```rust
use anthropic::types::beta::messages::{BetaMessageParam, MessageCreateParams};

let params = MessageCreateParams::new("claude-opus-5-6", [BetaMessageParam::user("Hello")], 16000)
    .add_beta("compact-2026-01-12");
```